**Our documents are spread across several systems. What does the litigation-legal plugin connect to out of the box, and what about Relativity or our email?**

Anthropic's Litigation Counsel Plugin ships with two general connectors in its `.mcp.json` file. **Slack** lets it search messages, read channels and find discussions. **Google Drive** lets it search, read and fetch documents. The plugin, part of the claude-for-legal repository, is designed to be useful with nothing connected at all. If you later want to pull from Relativity, DISCO, CLMs or email, integration skills for those systems can be added without changing the plugin's core architecture.